**Could someone paste a working client for the `anthropic` Python SDK 1.x that goes through a proxy, has a shorter connect timeout and retries at the transport level? I'm new to this library.**

This one covers all three:

```python
import httpx2 as httpx
from anthropic import Anthropic, DefaultHttpxClient

client = Anthropic(
    timeout=httpx.Timeout(60.0, connect=5.0),
    http_client=DefaultHttpxClient(proxy="http://proxy.example", transport=httpx.HTTPTransport(retries=1)),
)
```

`httpx.Timeout(60.0, connect=5.0)` sets the custom timeout, `proxy=` takes the proxy URL, and `httpx.HTTPTransport(retries=1)` adds the transport-level retry. Pay attention to the first line. The SDK's HTTP layer in 1.x is `httpx2`, a maintained fork of `httpx`, and the alias makes every `httpx.` name below it a `httpx2` object. An example written for 0.x looks identical except that it begins with `import httpx`, and on 1.x those objects must come from `httpx2`.